**Worked example: tracing the email attribute for Claude in PingFederate**

An administrator runs a Claude Enterprise organization with SCIM provisioning and single sign-on (SSO) through PingFederate, backed by LDAP. People authenticate but cannot reach their seats. The same method applies to Console organizations that use SCIM.

**First trace: SSO.** In the PingFederate Admin console, she locates the SP Connection for Claude and opens Attribute Contract Fulfillment. She finds the email attribute and follows it backwards. The value can pass through five layers (LDAP source → IdP adapter → adapter contract → SP connector → assertion), and an error at any of them sends Claude the wrong value, so she checks each one. The trace ends at the LDAP `mail` attribute.

**Second trace: SCIM.** Separately, she opens the outbound provisioning channel for Claude (in other setups, the SCIM provisioning connector) and traces the email it sends. This one ends at `uid`. Two traces that lead to different directory attributes confirm the mismatch.

**The fix.** Both paths must draw on the same LDAP or data store attribute. Her SP connection already uses `mail`, so she updates SCIM provisioning to use `mail` too. PingFederate does not carry a change from one to the other: the SP connection and the outbound SCIM channel are updated independently. Because her environment has a custom IdP adapter, she also confirms that the adapter's contract includes the canonical email attribute and that it is mapped through to the SP connection.

**The sync.** Existing records stay unchanged under an incremental sync, so she triggers a full sync in the outbound provisioning channel. Once the provisioning logs show the updated email values being sent, she asks people to try logging in again.